**Q: If I update my Claude Managed Agent's system prompt, I'm overwriting the existing config in place, right?**

Not in place. The agent object is immutable per version, so an update that changes the agent creates a new version instead of altering the one you had. In the PHP SDK's beta API you can see this in the return value:

```php
$updatedAgent = $client->beta->agents->update(
    $agent->id,
    version: $agent->version,
    system: 'You are a helpful coding agent. Always write tests.',
);
echo "New version: {$updatedAgent->version}\n";
```

`$updatedAgent->version` holds the new version, while `$agent->version` still refers to the one you started from. To see the agent's versions, call `$client->beta->agents->versions->list($agent->id)`. A session can name a particular version through the `version` key of its `agent` argument.